**Deleting a directory while a Claude Code background session is starting in it**

If the folder you launched a Claude Code background session from disappears partway through startup, the session never starts. There are two ways forward: put the missing folder back, or dispatch the session from a different directory that is present on disk, and then retry. Claude Code tells you which path vanished in a message of the form `Couldn't start a background session (working directory no longer exists or is not accessible: <path>)`.